# How to recover a Claude Code plugin eval suite after a usage or rate limit

Eval runs started by `claude plugin eval` use your own credentials, so they count against your plan's usage limits or your API bill, and a limit can be reached partway through a suite. These steps get you back to a usable result.

**1. Recognize the situation.** Hitting a limit does not stop the suite. It runs to the end and is not marked `partial`. The runs that ended on the usage-limit or rate-limit error score 0 without being graded, and the exit code is non-zero.

**2. Read the error for each affected run.** Without `--json`, look at the end of the run's progress line, where the text follows `error:`. With `--json`, the JSON result holds it at `cases[].arms.with[].error` for runs with the plugin loaded and at `cases[].arms.without[].error` for no-plugin baseline runs.

**3. Order the arguments correctly when asking for JSON.** The target goes before the flag:

```bash
claude plugin eval . --json
```

Writing the target after `--json` makes the command treat it as the output path, and it fails with `--json output path must end in .json`. Giving `--json` an explicit path that ends in `.json` also avoids the error.

**4. Resolve what the error reports.** For a usage or rate limit, that means waiting until the limit resets.

**5. Run the suite again.** If a full run would cross the limit a second time, shrink it with `--runs 1` or select fewer cases with a `--case` filter:

```bash
claude plugin eval . --runs 1
```